# Worked example: a hook that creates a secret object and a Job

An engineer runs on-demand runners for a Claude Code self-hosted environment (public beta on Team and Enterprise plans). For each spawn request, the orchestrator runs the `spawn-runner` hook, which must create one object holding a secret and one Kubernetes Job. Both manifests name their object after `CLAUDE_RUNNER_ORDER_ID`, the request's order ID, and each file holds a single object.

These lines go directly below the `#!` line:

```bash
set -e
PERMANENT=; permanent() { printf '%s\n' "$*" >&2; PERMANENT=1; exit 2; }
trap 'rc=$?; [ "$rc" -eq 0 ] || [ -n "${PERMANENT:-}" ] || exit 1' EXIT

if ! out=$(kubectl create -f secret.yaml 2>&1); then
  case "$out" in
    *AlreadyExists*) ;;
    *) printf '%s\n' "creating the secret object failed" >&2; exit 1 ;;
  esac
fi

if ! out=$(kubectl create -f job.yaml 2>&1); then
  case "$out" in
    *AlreadyExists*) ;;
    *) printf '%s\n' "${out:-kubectl create failed}" >&2; exit 1 ;;
  esac
fi
```

The first three lines make any unexpected failure exit 1, which keeps it retryable. Each object has its own create command, and `AlreadyExists` passes as success because a name built on the order ID can only collide when the request is redelivered.

The two error branches differ on purpose. Whatever the hook prints reaches the orchestrator's log, so the secret step prints fixed text, while the Job step prints the platform's answer.

To mark an answer as unfixable, the engineer would call `permanent` with a reason, such as `permanent "namespace claude-runners does not exist"`, because the trap downgrades a bare `exit 2` to 1. A `case` branch here runs in the main shell, as `permanent` requires. Calls inside `$( )`, `( )` or a pipe are not allowed.

As a last check, the engineer adds `no-such-command` under the `trap` line, runs the file, sees `echo $?` print `1`, and removes the line.